**I'm nervous about kicking off a long Claude Managed Agents run and finding a big bill afterwards. Can I put a ceiling on a single run?**

Yes, with a session budget, which is a hard spend cap on one session. Include a `budget` object when you create the session. This curl request caps the session at $25.00, since the amount is written in cents:

```bash
curl -X POST https://api.anthropic.com/v1/sessions \
  -H "Content-Type: application/json" \
  -H "x-api-key: $ANTHROPIC_API_KEY" \
  -H "anthropic-version: 2026-10-21" \
  -H "anthropic-beta: managed-agents-2026-04-01" \
  -d '{
    "agent": { "type": "agent", "id": "agent_abc123" },
    "environment_id": "env_abc123",
    "async_tools": { "type": "enabled" },
    "budget": {
      "type": "limit",
      "max_list_cost": { "amount": "2500", "currency": "USD" }
    }
  }'
```

The cap is measured at list prices, and you can add it only at creation time.